What should happen when a choir director's assistant asks to add a song after line 12 of a set list that has only 8 lines? The developer's first version padded the file with blank rows until the number fit.

The set list lives in the Claude API memory tool, where `claude-opus-5-6` requests edits and the app's handler carries them out. For the `insert` command, which adds `insert_text` after line `insert_line`, valid values run from 0 to the file's line count. An 8-line file accepts 0 through 8. Anything else should get this recommended error, with `is_error` set to `true` on the tool result:

```text
Error: Invalid `insert_line` parameter: {insert_line}. It should be within the range of lines of the file: [0, {n_lines}]
```

For this set list, `{insert_line}` is filled in as 12 and the range reads `[0, 8]`.